**Q: Quick one on self-hosted sandboxes: who, besides my client, is able to answer a custom tool call?**

Any code that can use the worker's credential. In a self-hosted sandbox for Claude Managed Agents (beta), such code can send a custom tool's result just as your client would.

The consequence shows up in approval flows. Say a custom tool asks a person whether a shipment may be released, and a result comes back saying yes. That result can't demonstrate that a person made the decision, because other code with the worker's credential could have produced it. In a session with async tools, where the agent calls tools from scripts, base the release on approval records filled from the approver, and check them in your code that performs the step.